The enterprise admin guide, linked from Claude Academy's "Set up and govern Claude Code" page, lays out a Claude Enterprise rollout in four phases. The first is technical setup, the second is launch, the third is enablement, and the fourth is scaling adoption. Administrators planning a rollout use it to see those stages in order.